The Claude Platform on AWS, Anthropic's service giving AWS customers the full set of Claude Platform features, came with a statement about geographic coverage. On May 11, 2026, Anthropic said it would be available in most AWS commercial regions. Anthropic also said it would support two inference geographies, global and U.S. The regional wording was "most" commercial regions rather than all of them.